An unresolved `server_tool_use` block is one that appears in a Claude API response without a matching result block. It stands for a call to a server tool (a tool Claude runs internally) that is not complete yet. Such a block can share a response with a client `tool_use` block, the kind your code has to run. The missing result block isn't lost; it arrives in a later response.